Last month Darnell's team archived an older certificate for their tunnel. Now he is assembling a history of every certificate the tunnel has had, and the old one is missing from what Terraform returns.

The cause is a default in the Anthropic Terraform provider. Its `anthropic_beta_tunnel_certificates` data source, which lists the certificates registered against a tunnel, has an optional boolean argument called `include_archived`. This argument controls whether archived certificates appear in the results, and it defaults to false. Because Darnell never set it, archived certificates were left out.

He sets it to true:

```hcl
data "anthropic_beta_tunnel_certificates" "history" {
  tunnel_id        = "tnl_..."
  include_archived = true
}
```

The `items` list then includes archived certificates too. He can recognize them by `archived_at`, which holds a datetime for an archived certificate and is null for one still in the trusted set.